A new administrator at an engineering consultancy opens Organization settings > Artifacts on a Claude Team plan. She expected app installs to be on by default, but every switch for them is off. Her organization uses organization-wide zero data retention (ZDR).

This is the expected starting point for the beta that installs artifacts as apps. Organizations with customer-managed encryption keys (CMEK) or organization-wide ZDR start with Install as app, App permissions, and Full access to the computer all off, and so do some K-12 organizations. Organizations with HIPAA-ready configurations or a hybrid deployment can't turn the three settings on at all, and K-12 organizations can't turn on Full access to the computer.

One warning matters before she turns on Install as app: zero data retention, whether organization-wide or for Claude Code, doesn't cover these installed apps.